**HTTP tuning blocks in `gateway.yaml`**

`access_control`, `limits`, `timeouts`, and `rate_limits` are four top-level blocks in `gateway.yaml`, the single YAML file that configures a Claude apps gateway deployment. Together they tune the gateway's HTTP surface: IP allow and deny lists, request size caps, the wait for an upstream's first byte, and per-IP sign-in limits. All four are optional. An omitted block takes its defaults, and those defaults suit most deployments.